**What else might change with the key?**

While writing a change ticket, a developer at a construction estimating firm reached the field labeled "side effects." The ticket moves a Claude Platform workspace to an encryption key that the firm holds, with data remaining on Anthropic's storage. A later ticket may hand review of flagged cases to the firm's own staff.

Both changes belong to Enterprise Data Controls, which covers two choices on Anthropic-managed storage: using a customer-managed key and turning off Anthropic Human Review. Access Transparency should be listed on both tickets, since either choice can turn it on. The key change can do so without the review change, and the reverse also holds.

The firm receives Enterprise Data Controls by accepting the EFS and Enterprise Data Controls terms on Claude Platform. The same acceptance grants Enterprise Frontier Safeguards (EFS), the beta Zero Data Retention offering for eligible organizations.